**One more test before any number is published**

A Claude API configuration chosen as fastest on an eval still has to repeat its showing. It runs anew beside the current setup and up to two configurations it tied with, on tasks held aside earlier if there are any, and the report takes its figures from that pass. Should quality fall below the bar there, or the second wait exceed its limit, the next tied or next eligible configuration steps in and gets the same treatment. This fresh full pass is the final re-run of a measured latency search.